The `prefix_mismatch_behavior` field of the Claude API should always carry an explicit value, either `"error"` or `"drop_block"`. It decides how a request is handled on preserved-thinking models, such as Claude Fable 5.1 or Opus 5.5+, when a thinking block fails to match the history sent with it. Leaving the field out is unsafe for two reasons. Defaults vary by model and by surface, and an unset field can mean that the check is only recorded and never applied.